A language-learning app uses Claude to screen messages between pen pals. After each prompt edit, the developer reads a few results and decides by feel whether things improved. The product manager wants a number instead.

Content moderation is a classification problem: each message is assigned a label, such as violation or no violation. That means the accuracy of a Claude moderation system can be measured with the same techniques described in the Claude Cookbook's classification recipe, at https://platform.claude.com/cookbook/capabilities-classification-guide.

The developer has a natural starting point in examples of content that should be flagged and content that should not, including edge cases. One such pair is the harmless "The main actor really killed it!" and the threatening "I am coming after you and your family." Applying the recipe's techniques gives an accuracy result to report. In production, the team can keep assessing performance regularly by tracking metrics such as precision and recall.